Version 2.0.0 of the Anthropic Go SDK is the first release to use Claude API version `2026-10-21`. Its module path is `github.com/anthropics/anthropic-sdk-go/v2`, and the package is imported under the name `anthropic`. The pairing follows from how the SDK is versioned: requests use the API version that was current when the SDK's major version was released.

```go
import (
	"github.com/anthropics/anthropic-sdk-go/v2" // imported as anthropic
)
```